An infrastructure lead, Hana, is cleaning up machine identities in her Anthropic organization. She wants to know which federated access rule points to which service account, and she has been guessing from rule names.

The link is stated in the data. In the example response of the Claude API's List Federation Rules endpoint, `GET /v1/organizations/federation_rules`, a rule carries a `target` object:

```json
{
  "target": {
    "service_account_id": "svac_01SDCCSbTxrXDpWc1phhtcfK",
    "type": "service_account",
    "service_account_name": "service_account_name"
  }
}
```

Its `type` is `service_account`, the `service_account_id` begins with `svac_`, and `service_account_name` gives the name. Hana goes through the `data` array and groups the rules by `target.service_account_id`, printing the name beside each group. The request needs an OAuth access token with the `org:admin` scope; an Admin API key is not accepted.